**I thought every 1M model in Claude Code compacts near 400K by default now, but my scheduled task ran far past that. Why?**

The 400K default has exceptions. On a current native 1M model (the Fable models, Sonnet 5 and later, Haiku 5.5, or Opus 4.7 and later), the default auto-compact window, meaning how full the context gets before compaction, is 1M in Desktop scheduled tasks, cloud scheduled tasks, and sessions in a self-hosted environment. It is also 1M on Claude Code versions before v2.1.334. For a local Desktop session, check the Code tab's Claude Code version, which can differ from your terminal's.

To compact sooner, update Claude Code if you run an older version, or set a smaller window, for example with `CLAUDE_CODE_AUTO_COMPACT_WINDOW=200000`.